**Q: I keep seeing two names, "Console Admin API key" and "Enterprise Admin API key." Same thing, rebranded?**

They are two different credentials for two different kinds of Claude organization, and their reach is defined differently.

A **Console Admin API key** belongs to a Claude Console organization, the kind used to build with the Claude API. It manages the whole organization, and only admins can create one.

An **Enterprise Admin API key** belongs to a Claude Enterprise organization, the kind used for Claude apps such as claude.ai. It manages that organization through the APIs that its scopes cover, so its scopes determine what a program can do with it.

Pick the key by first identifying which organization you need to manage.